ToolUniverse, available to Claude as a desktop extension in the Claude Desktop App, acts solely as an integration platform for third-party scientific databases and services. All copyrights and intellectual property rights for the data, content, and services belong to their original sources and owners. ToolUniverse bears no responsibility for the accuracy, completeness, or continued availability of these external resources.